**Our Claude API app feels slow. I was going to turn on every speed setting I could find. Good place to start?**

Profile it first. Read the code that calls the Claude API and any timing logs you have, and work out two things: what people are waiting for, and where the time goes. A task's time comes from the number of calls, the time to first token, the output tokens and the speed at which they arrive, and everything outside the model, such as tool execution and retries. With that picture, pick the two or three changes that fit your code. For each one, note what it risks and what measuring it would take. Running `/claude-api latency-optimize` with nothing after it follows this order.